An assistant wired to a calendar server, a document server and a ticketing server may end up with dozens of tools, though a question about next week's meetings touches few of them. To surface only relevant tools per query in the Claude Messages API's MCP connector (beta), which reaches remote Model Context Protocol (MCP) servers, consider pairing the Tool search tool with `defer_loading`:

```json
"tools": [
  {"type": "mcp_toolset", "mcp_server_name": "mcp-server-1"},
  {"type": "mcp_toolset", "mcp_server_name": "mcp-server-2",
   "default_config": {"defer_loading": true}}
]
```

This fragment shows only the two toolsets, with loading deferred for the second.